A studio making a detective game uses agents to playtest its cases. The lead developer wants a review pass over their old transcripts that follows her own prompts, uses models she picks, and handles the findings in a way specific to her game. The built-in option leaves her wanting more control.

That option is a dream in Claude Managed Agents, a research preview job on the Claude API that turns a memory store and past session transcripts into a reorganized store. For more control, she can build a custom dream. The Claude Cookbook recipe "Dreaming with a dynamic workflow" shows how to do so with prompts and models of her choosing. She decides when it runs, which transcripts it reads, and what it does with them. The recipe is at https://platform.claude.com/cookbook/managed-agents-cma-dreaming-with-a-dynamic-workflow.